**Q: It seems slower to have Claude raise every timesheet problem with me. Why doesn't the payroll skill just fix the errors itself?**

That behavior is deliberate. Anthropic's payroll-prep skill, in the small-business plugin, sends every anomaly flag (a note that something in the hours or rates looks wrong) to the owner and never has Claude correct one silently. The skill explains this with the case of a missed punch. There is a real answer for when that person worked, and only the employee and the owner know it. If Claude inserted a plausible guess, the result would be a wrong paycheck that looks correct on the report.